A dairy cooperative's reporting tool calls Claude through the Claude API at headquarters and through Amazon Bedrock at a regional office. A find-and-replace on the model name upgrades headquarters, and the developer asks whether the regional office takes the same string.

It takes a different one. On every platform other than Amazon Bedrock, the Claude Fable 5.2 model ID is `claude-fable-5-2`, so the Python change from Claude Fable 5.1 is one line:

```python
model = "claude-fable-5-1"  # Before
model = "claude-fable-5-2"  # After
```

Amazon Bedrock expects an inference profile ID, for example `global.anthropic.claude-fable-5-2`. The regional office must also send its requests to the `bedrock-runtime` endpoint, because no other Amazon Bedrock endpoint serves Claude Fable 5.2.